If results from Claude Sonnet 5.6 are not good enough at `medium` effort, jumping straight to `max` risks a much larger token count without any improvement, so `high` and `xhigh` come first. Going down to `low` saves tokens at the price of less self-checking. These five values make up the effort parameter, and the recommended baseline is the default `medium`, set explicitly before comparing levels on your own tasks.